A rollback by redeploy, where self-hosted Claude Managed Agents goes back to the release it ran before an upgrade, involves an outage that you should plan for. This holds on Kubernetes and on Docker Compose. The work opens with stopping your clients and letting running sessions finish if they can. Next, stop any workers that you started yourself. The platform-specific steps for replacing the release follow.